**Q: Usage and Cost Analytics API: one endpoint for tokens and dollars, or separate ones?**

Separate. Anthropic's Usage and Cost Analytics API, which is in beta, consists of two endpoints, and each answers a different question:

- `GET /v1/organizations/analytics/usage` gives token counts and request counts.
- `GET /v1/organizations/analytics/cost` gives cost, reported in USD.

To learn how many tokens a model consumed last week, or how many requests your organization made, call the usage endpoint. When finance asks how much money was spent, call the cost endpoint. A report that shows volume and dollars side by side draws on both.